Marco, a sound designer, keeps a homemade Python script that catalogs the audio files on his studio computer. Each time he wants Claude Code's help, he runs the script and pastes its output into the chat.

A local stdio server suits his case. The Model Context Protocol (MCP) is an open source standard that connects Claude Code to external tools, and a stdio MCP server runs as a local process on the user's own machine. That makes stdio servers ideal for custom scripts and for tools that need direct system access, and Marco's catalog is both.

Once he has built an MCP server around the script, he adds it with the launch command after the double dash:

```bash
claude mcp add --transport stdio myserver -- python server.py
```

Claude can then use the tool directly instead of working from pasted text.